**Half my company lives in Teams and Outlook. Which connector gets those into my daily Cowork roundup?**

Add the Microsoft 365 connector. Once it is connected, Claude can sweep both Teams chats and Outlook threads, so your daily message roundup in Claude Cowork covers the Microsoft side along with anything else you've connected, such as Slack or Gmail. A connector is the link that lets Claude work directly with a tool, under permissions you control. One limit applies to Teams: Claude can't save reply drafts there, so any Teams replies it writes during the sweep stay in the chat.